`terraform import` is supported for the `anthropic_beta_rbac_group` resource of the Anthropic Terraform provider. The command takes the resource's address in the configuration and the ID of an existing RBAC (role-based access control) Group:

```shell
terraform import anthropic_beta_rbac_group.example_beta_rbac_group '<rbac_group_id>'
```

In this example, `example_beta_rbac_group` is the resource's label and `<rbac_group_id>` is a placeholder for the real group ID.